Hannah, a freelance photographer in Denver, has decided to let Claude help with her QuickBooks bookkeeping, but she doesn't know where to switch it on. The feature comes as a plugin called Intuit QuickBooks, and she has to install it before Claude can work in her books. The steps are:

1. Open Plugins at claude.ai/plugins.
2. Type "QuickBooks" in the search.
3. Select "Intuit QuickBooks" and click "Add."
4. Click "Finish setup" if that option appears.
5. Click "Try in chat."

Installing does not link her books yet; Claude asks her to connect her QuickBooks account the first time she uses the plugin. Intuit QuickBooks in Claude is available in the United States for all plans on web and desktop. Had Hannah been on a Team or Enterprise plan, an Owner or Primary Owner would need to add the plugin and connector first.